# Code review: a retry loop for approving Connector Requests

This bash script approves a Connector Request (members' requests for one directory connector) through the Admin API's beta Connectors API. That API is for Claude Enterprise organizations only, and excludes Claude Platform (Claude Console) organizations and organizations with HIPAA readiness enabled.

```bash
for attempt in 1 2 3; do
  status=$(curl -s -o response.json -w '%{http_code}' \
    https://api.anthropic.com/v1/organizations/connector_requests/$DIRECTORY_CONNECTOR_ID/approve \
    -X POST \
    -H 'Content-Length: 0' \
    -H 'anthropic-version: 2026-10-21' \
    -H 'anthropic-beta: ce-connectors-2026-09-16' \
    -H "Authorization: Bearer $ANTHROPIC_API_KEY")
  [ "$status" = "200" ] && break
done
```

**The request itself is correct.** Approval is a POST without a body, and the required beta header is present. Check that the key is an Admin API key holding the `write:connector_requests` scope.

**The loop ignores the error code.** It repeats every failure alike. The specific cause sits at `error.details.error_code` in the response body, so extract it before deciding. General HTTP errors are possible too.

```bash
code=$(jq -r '.error.details.error_code' response.json)
```

**Stop on `too_many_connector_requests`.** This 400 means the endpoint cannot read all the connector requests in one call, and a retry will not change that. Print the message, since it identifies the filter, if any, that narrows the call.

**Escalate `connector_requires_setup`.** With this 400, the connector needs input that only claude.ai's settings accept, so the API cannot enable it. Notify an owner, whose enabling of the connector in claude.ai approves the request.

**Keep retrying on `block_not_removed`.** This 503 reports that the connector was enabled and the request approved, while the Connector Request Block, which keeps members from asking for the connector, stayed in place. Repeating the call finishes the work, and so does deleting the block.